**Build your own detection or use a vendor**

Hannah's community app, built on Anthropic's API, now lets members post photos and message each other. Two volunteers skim uploads by hand in the evenings and cannot keep up.

When a deployment lets users upload or generate images or videos, or interact with other users, the developer can implement child safety detection on its own infrastructure. Hannah's app qualifies through both photo uploads and member messaging.

She has two routes. Her team may build custom classifiers tailored to its threat model, meaning the specific risks her platform faces. For many organizations, though, a vendor or partner solution may be the more practical path. Several providers offer image, video or text classifiers, or hash-matching, which can check content against known child sexual abuse material (CSAM). Anthropic does not require a particular vendor, and the Tech Coalition's free Pathways program can help companies evaluate and access detection options.